Claude's own tool-calling turn must sit between the question and the retrieved documents when an app asks claude-opus-5 for a cited answer through the Messages API. The full order is question, assistant turn, then a user message with the tool result. In Python, with `response` as the first reply, `tool_use` as its tool call and `results` as the `search_result` blocks that have citations enabled:

```python
messages = [
    {"role": "user", "content": "How do I configure the timeout settings?"},
    {"role": "assistant", "content": response.content},
    {"role": "user", "content": [
        ToolResultBlockParam(type="tool_result", tool_use_id=tool_use.id, content=results)
    ]},
]
```

Passing this `messages` list to a second `client.messages.create` call yields the final answer.